Client tools and server tools are the two kinds of tools in the Claude API, and the main difference between them is where the code runs. A client tool runs in the developer's application. A server tool runs on Anthropic's infrastructure. A `get_weather` function that a developer defines is an example of the first kind, and `web_search` is an example of the second.